A chief information security officer planning next year's team wants to know which tasks an AI-backed monitoring tool covers and at what skill level. Anthropic's case study on Panther lists five security functions that the platform powers with Claude in Amazon Bedrock. The first is interactive analysis and correlation of security alerts. The second is automated alert triage, which the case study places at junior/mid-level analyst capability. The platform also recommends security rule refinement, supports detection-as-code feedback loops (detection-as-code means detection rules written as code), and performs novel pattern detection across enterprise data. The Claude models that Panther's founder Jack Naglieri named are Haiku for simpler summarization and Claude 3.5 Sonnet for more sophisticated analysis.